The Skills extension for the Model Context Protocol (MCP) is a published extension associated with the Skills Over MCP Working Group. It uses MCP Resources for file reads and defines directory reading as optional. It has no dependency on filesystem write operations. The Filesystems Working Group charter lists Skills Over MCP as a related group and calls for coordination on future resource operations that affect skills.